**First week with the Claude API. I want to store my users' tokens in a vault, and someone mentioned I need a "beta header." What is that, and which one?**

The one you need is `managed-agents-2026-04-01`. A beta header gives you access to experimental features and new model capabilities before they become part of the standard API. Vaults, the Claude Managed Agents feature for registering per-user credentials and referencing them by ID at session creation, are in beta on every model, and this is the header they require. In the Python SDK, the vault methods sit under `client.beta`:

```python
vault = client.beta.vaults.create(
    display_name="Alice",
    metadata={"external_user_id": "usr_abc123"},
)
```